Claude in Excel proactively points out problems once it has read a workbook. It catches reconciliation gaps, duplicate entries and missing data across multiple sheets, and it presents all of its findings upfront. The user then picks the first issue to work on, for instance by replying "Yes, please look at the reconciliation issue first."